**A Claude Code hook gets `tool_name` and `tool_input` but no `tool_use_id`**

A script written for `PreToolUse` can't rely on `tool_use_id` if it is reused on the event that fires when Claude Code is about to ask for permission, because that event's input omits the field. The script still gets `tool_name` and `tool_input`, along with `session_id`, `transcript_path`, `cwd` and `permission_mode`, and an `mcp_server` object when the tool comes from an MCP server. It can identify this input by its event name:

```text
"hook_event_name": "PermissionRequest"
```